**Do I need to build my own cost tracking for Managed Agents, counting tokens from every request and multiplying by prices?**

No, cost attribution is built into the Managed Agents beta API. A session runs as one or more threads (in a multi-agent team, the orchestrator has one and each worker has its own), and every thread carries a cumulative `usage` object, so the token counts are already summed for you.

The money figure is provided too. Both the session and each individual thread report `usage.list_cost`, which is the token cost at public list rates, computed server-side. Read it on a thread to see what that agent cost, or on the session to see what the whole run cost.